**Q: STEP file, no drawing, no CAD. What does rfq-to-quote do?**

A STEP file with no drawing is path C1 of step 7, the design step in the rfq-to-quote skill of the Claude for Manufacturing plugin. With no CAD available, the skill works through three fallbacks in order. First it reads the STEP as a text file under the label "C1: STEP read without CAD (unverified)", citing every value and labelling each one unverified. Failing that, it uses a hand-entered feature list. If that isn't possible either, it skips step 7 and labels the skip.